A security engineer named Tomasz is writing a script to see which workspaces each of his organization's service accounts belongs to. He reached for the Admin API key he already had on hand, and the request did not go through.

That credential is the problem. List Workspaces For Service Account, the beta Claude API endpoint at `GET /v1/organizations/service_accounts/{service_account_id}/workspaces`, does not accept Admin API keys. It requires an OAuth access token carrying the `org:admin` scope, and there are two ways to get one. The first is to log in with that scope:

```bash
ant auth login --scope org:admin
```

The second is to obtain the token through a workload identity federation (WIF) rule. Either way, Tomasz sends the resulting token in the `Authorization: Bearer` header in place of the Admin API key.